Each Monday a bakery gets a flour bill for the same amount from the same mill, and the owner wants to know what makes two bills look like a double entry. For a Xero ledger, the month-end-prep skill in Anthropic's Small Business plugin flags a pair as a suspected duplicate when all four of these hold:

- The `contact.name` is the same.
- The `total` is the same, within 0.01 in the business currency.
- The dates fall within 5 calendar days of each other.
- Both are unpaid (`AUTHORISED`), or one is unpaid and one paid within the window.

A flag is only a suspicion, and Claude presents the pair to the owner. The skill notes that recurring weekly bills from the same supplier are the usual false positive.